**Q: I thought the token counter only looked at messages. Do I have to estimate my system prompt and tool schemas separately?**

No separate estimate is needed. In the Anthropic Python SDK for the Claude API, `client.messages.count_tokens` accepts `system` and `tools` arguments alongside `model` and `messages`. When you supply them, the `input_tokens` value that comes back covers the system prompt and the tool definitions as well as the messages.

```python
result = client.messages.count_tokens(
    model=MODEL,
    system=SYSTEM_PROMPT,
    tools=TOOLS,
    messages=[{"role": "user", "content": "hi"}],
)
print(result.input_tokens)
```

In this snippet, `client` is an `anthropic.Anthropic()` instance, and `MODEL`, `SYSTEM_PROMPT` and `TOOLS` hold your own model name, system prompt and tool list. The Claude Cookbook's Cost Optimization guide uses this call to measure the system prompt and 12 tools of its example claims agent in a single count.